The settings screen of a comic-lettering app needs a model picker grouped under family headings. Its agent chats with artists while page exports run, and the backend uses Claude Models on Google Cloud (Anthropic managed). The developer needs to know what goes under each heading.

This behavior comes from async tools in Claude Managed Agents, a beta feature that keeps the agent responsive during tool calls. On that platform and on the Claude API, 14 models are listed:

- Claude Fable (three): 5.2, 5.1, 5
- Claude Mythos (three): 5.2, 5.1, 5
- Claude Opus (four): 5.6, 5.5, 5, 4.8
- Claude Sonnet (three): 5.6, 5.5, 5
- Claude Haiku (one): 5.5

Whichever model the artist picks, the session is created with `async_tools` set to `{"type": "enabled"}` and the beta header `managed-agents-2026-04-01`. On Claude Platform on AWS, the Mythos heading would drop out.